Samuel Okoye administers Claude for a publishing house. He has just heard that chat and Cowork are coming together, and his instinct is to start changing settings right away. He has not yet worked out how employees will be affected, and nobody outside his team has been told.

He is looking at a move to unified Claude, the experience that joins chat and Cowork. In the Claude Academy collection "Move your organization to unified Claude," for Enterprise Owners, admins and security teams, the first of four stages is called "Understand the change." It has two parts. Samuel first sees what changes for the organization's members. Then he forwards that information to three groups: IT, security and procurement. Agreeing on settings belongs to the third stage, "Set up and pilot," which follows the security review in stage two.